**My Jira API response is full of fields called customfield_ followed by a number. How do I tell what they are?**

That naming is normal: in the Jira Cloud REST API all custom fields appear as `customfield_NNNNN`, with NNNNN standing for a number. To find out which one is which, get the mapping from `/rest/api/3/field`. The jira-api skill in Anthropic's claude-tag-plugins repository adds a warning in its endpoint reference: the field's `id` is stable, but the display name isn't. Code that matches on the name can therefore break when the name changes, while code that uses the `customfield_NNNNN` id keeps pointing at the same field.